# Test plan for a parser of `admin_connector_request_resolved` activities (Python)

The Activity Feed of the Claude Enterprise Compliance API records decisions about members' connector requests as `admin_connector_request_resolved`. The function below turns two of that activity's fields into a label. The table gives the cases it has to pass.

```python
def label(decision: str, resolved_count: int) -> str:
    if decision == "dismissed":
        return "denial or block set"
    if decision == "approved" and resolved_count == 0:
        return "matches block removal"
    if decision == "approved":
        return f"approval answering {resolved_count} waiting member(s)"
    return "unknown"
```

| Case | `decision` | `resolved_count` | Expected label |
| --- | --- | --- | --- |
| A key approves while four members wait | `approved` | `4` | approval answering 4 waiting member(s) |
| An owner denies in claude.ai | `dismissed` | any | denial or block set |
| A key denies | `dismissed` | any | denial or block set |
| A block is set | `dismissed` | any | denial or block set |
| A block is removed on its own | `approved` | `0` | matches block removal |

Three rows share a label because the activity never says whether a block was set or removed. To see which connectors are blocked from requests, call `GET /v1/organizations/connector_request_blocks`.

Add two checks outside the function. First, feed vocabulary must not leak into request records. An entry from `GET /v1/organizations/connector_requests`, or from `GET /v1/organizations/connector_requests/{directory_connector_id}`, has the status `pending`, `approved` or `denied` and shows who decided, whereas the feed says `dismissed`.

Second, fail any code path that uses the activity's `mcp_server_id` as a connector's `id`. That field identifies the directory connector the request was for, and a decision made in claude.ai can carry an older identifier there.

The endpoints named here belong to the Admin API's Connectors API, which is in beta for Claude Enterprise, requires `anthropic-beta: ce-connectors-2026-09-16`, and is unavailable with HIPAA readiness enabled.